**Launch is next week and I plan to loop over our whole customer table calling `POST /v1/user_profiles`. Anything to arrange first?**

Talk to your Anthropic account team before you run the loop. Creating Claude API user profiles is rate limited, and the account team can raise that limit for a bulk registration of an existing customer base.

If the script goes over the limit, the API answers with a `429` error that includes a `retry-after` header. That error concerns how fast you create profiles and says nothing about the total, because an organization can hold any number of them. Save each returned ID on the customer's record as you go, since calling create again for the same customer makes another profile.